Tying Google Cloud access to one GitHub repository is done through its numeric ID, `<repo-id>`. An attribute condition compares `assertion.repository_id` with that ID, and a service account grants `roles/iam.workloadIdentityUser` to this principal set:

```text
principalSet://iam.googleapis.com/projects/PROJECT_NUMBER/locations/global/workloadIdentityPools/POOL/attribute.repository_id/<repo-id>
```

The GitHub provider uses issuer `https://token.actions.githubusercontent.com` and the mapping `google.subject=assertion.sub,attribute.repository_id=assertion.repository_id`. Together they make up the Workload Identity Pool through which the Claude Security Plugin's GitHub Action signs in.